`permissions.blockReadsOutsideWorkingDirectories`, available in Claude Code v2.1.257 or later, denies sandboxed commands read access to your home directory and other user-file roots when sandboxing is on, and then re-opens a set of locations. These are the working directories, any worktrees Claude Code creates during the session, the session temp directory, and the portions of `~/.claude` that commands depend on, skills and plugins among them. For as long as the block is in force, Claude Code disregards `allowRead` and `allowWrite` entries that come from repository settings.